Getting a second opinion from a stronger model in Claude Code remains possible by asking Claude to use a subagent with that stronger model. Anthropic pointed to this option in a changelog entry dated December 21, 2026. It was addressed to users who still want that kind of second opinion once the experimental advisor, Claude Code's feature for a second model's input, turns off.